**Is it safe to commit an MCP Inspector `mcp.json`?**

Committing, syncing or handing over the MCP Inspector's `mcp.json`, `client.json` and `oauth.json` does not leak the credentials the Inspector manages, since it holds them in a separate secret store. Check the `headers` object before you share `mcp.json`, though. Headers are never moved to the secret store and are saved exactly as you entered them:

```json
"headers": { "X-Tenant": "acme" }
```

A header like this one stays in the file as shown, and so would any header that carries a credential.